**The MCP Code of Conduct is a GitHub thing, isn't it? I assumed Discord chat and working group calls are informal and outside it.**

That assumption is wrong. The Model Context Protocol (MCP) project's Code of Conduct applies in every repository, every channel and every meeting. It covers a comment on a pull request in the specification repository, an issue in an SDK repository, a message in a Discord channel such as `#general` or `#python-sdk-dev`, and what you say at a working group or interest group meeting. MCP meetings are open to anyone, and you need no invitation or role to attend or speak, but the Code of Conduct holds there as it does on GitHub. Before attending a meeting, the project also asks you to read its Antitrust Policy.